# Troubleshooting dynamic workflows in Claude Managed Agents

These entries cover agents that use the `multiagent_20261001` type in Claude Managed Agents (beta). A workflow run is the background execution of a program that the agent writes to coordinate many agents. On Amazon Bedrock this type isn't available at all.

### An agent update or a new session fails with a 400 error

Look for custom tool names that begin with `ant__`, a reserved prefix. An agent holding such a tool can't be updated until the request sends `tools` without that name, so rename or drop the tool in the update that enables dynamic workflows. For a refused session, check more widely: the tool may belong to the session's agent or to any agent in `subagents.predefined_agents` or `workflows.predefined_agents`.

### An agent can't be added to another agent's list

See whether the agent being added has `multiagent` set. That rules it out both as a subagent of another agent and as an entry in another agent's `workflows.predefined_agents`. An agent may still list itself in either place:

```json
{ "type": "self" }
```

Reading the agent afterward shows its own `id` and `version` in that spot, which is expected.

### The agent was changed, but a session behaves as before

The session copied the workflows setting at the moment it was created. Create a new session to get the changed setting.

### Runs have paused

The session may have reached its budget, which counts workflow runs toward the session's spend. Raise or remove the budget, and the runs it paused resume. A run that an interrupt also paused does not resume from the budget change.

### A running session needs a spending cap

A budget can't be attached to an existing session. Set one when creating the session.